Confirmation that a sensitivity table in a Leveraged Buyout (LBO) model is wired correctly comes from its center cell, whose output has to match the IRR or MOIC the model actually produces. For that test to work, the grid needs a true center, so it is 5×5 or 7×7, and both axes step evenly around the base case as `[base-2Δ, base-Δ, base, base+Δ, base+2Δ]`. Bold font and the medium-blue fill `#BDD7EE` mark the center. These requirements are in the checklist of the lbo-model skill, part of the model-builder plugin in anthropics/financial-services.